**The `modelOverrides` setting in Claude Code on Amazon Bedrock**

`modelOverrides` is a setting in the Claude Code settings file that maps model versions to Amazon Bedrock application inference profile ARNs. Each key is a model version and each value is an ARN. This example gives two Opus versions distinct profiles:

```json
{
  "modelOverrides": {
    "claude-opus-4-7": "arn:aws:bedrock:us-east-2:123456789012:application-inference-profile/opus-47-prod",
    "claude-opus-4-6": "arn:aws:bedrock:us-east-2:123456789012:application-inference-profile/opus-46-prod"
  }
}
```

When a user selects either version in `/model`, Claude Code calls Amazon Bedrock with the ARN mapped to it.